Tomás has been organizing calls for an active MCP community group since before it had any formal status. When he hears that groups were given official definitions, he worries about new paperwork and a reorganized routine.

The relevant document is SEP-1302, created on 2025-08-05 and now Final, which formalized Model Context Protocol Working Groups (solutions and deliverables) and Interest Groups (problems and discussion). On backward compatibility, it suggested no major change to the day-to-day work of existing groups. Active groups would easily meet the stated expectations as long as they kept doing what they were already doing. For Tomás, that meant carrying on with the group's usual activity, since the reassurance applied to active groups, while stale ones had a path to retirement. The SEP also laid out a migration path for all groups. It remains a record of the accepted design, without later changes.